**Q: When Claude takes over a read that a subagent couldn't complete in the pre-meeting skill, how does it pick up any system-specific instructions?**

It checks the plugin's provider files first. In the pre-meeting skill of Claude for Financial Advisors, each system is normally read by a dispatched `source-extract` subagent, and Claude finishes a read inline when that dispatch fails or doesn't return. Before its first call on such a read, Claude is told to list `${CLAUDE_PLUGIN_ROOT}/providers/`. If that directory holds a folder named for the system, Claude reads every file in it and follows those instructions for the whole read. The inline read thus follows the same provider file that the dispatched read would have followed.